A game studio's repository has a written conventions file saying that save data is stored as JSON. Tomás switches the format in a pull request, and six months later a new hire is misled by the stale sentence. He wants mismatches like this caught before merging.

Code Review for Claude Code, which comments on GitHub pull requests, does this when the conventions live in the repository's `CLAUDE.md` files. It reads them and treats newly introduced violations as nit-level findings. A nit, marked 🟡, is a minor issue worth fixing but not blocking. If a PR changes code in a way that makes a `CLAUDE.md` statement outdated, Code Review also flags that the docs need updating, which covers Tomás's format change.

Code Review is offered on Team and Enterprise plans and is unavailable to organizations with zero data retention enabled.